Step 4 of `trade-study-report`, a skill in the Claude for Manufacturing plugin, is the sensitivity analysis, and the skill marks it "Always. Never optional." Claude is told to vary the criterion weights across a plausible range and report three things: where the winning design option flips to another one, which criterion the decision actually rests on, and which options win under which weighting regimes.